**Q: Our customers each run their own authorization server and will type in their own MCP URL when they connect from Claude. Which sign-in method should we aim for?**

For a Claude connector listing with a **URL pattern**, where each user enters a URL that must match your regular expression, work down this list in order:

1. **Client ID Metadata Document (CIMD).** Every customer's authorization server must advertise both `"client_id_metadata_document_supported": true` and `"none"` in `token_endpoint_auth_methods_supported`.
2. **Dynamic Client Registration (DCR).** Every customer's authorization server must expose a `registration_endpoint`.
3. **Credentials entered at connection time**, when the customers' authorization servers support neither of the above. Each customer then has to create an OAuth client for Claude on their own.

Anthropic-held client credentials (`oauth_anthropic_creds`) aren't a candidate here, since they don't work with a URL pattern.